**Do I have to hand-write JSON schemas for Claude tools in Rust?**

*I've done tool use with the Claude API by writing out JSON schemas manually. Is it the same chore in the Anthropic Rust SDK?*

It isn't required. The Anthropic Rust SDK (beta) lets a Rust type describe a tool's input. Derive `serde::Deserialize` and `schemars::JsonSchema` on a struct, and the `schemars` crate generates the schema from the type together with its doc comments. Build the tool with `Tool::for_type`, then attach it through `.add_tool(tool)` on the request builder:

```rust
// cargo add anthropic schemars serde --features anthropic/schemars,serde/derive
#[derive(serde::Deserialize, schemars::JsonSchema)]
struct GetWeather {
    /// The city to look up
    city: String,
}

let tool = Tool::for_type::<GetWeather>("get_weather").description("Get the weather in a city");
let params = MessageCreateParams::builder()
    .model(Model::ClaudeOpus5_6)
    .max_tokens(1024)
    .add_tool(tool)
    .messages([MessageParam::user("What's the weather in Paris?")])
    .build();
```